An incident-response bot at a hosting company has been tuned around Claude Opus 4.7, and nobody wants to replace it yet. The on-call lead would like a newer model to suggest a course correction during long troubleshooting sessions.

The advisor tool, in beta on the Claude API, does this: Opus 4.7 remains the executor in the top-level `model` field, and an advisor model named in the `advisor_20260301` tool definition provides guidance mid-generation. Executors `claude-opus-4-7` and `claude-opus-4-8` have identical options, 13 in all:

- Claude Mythos 5.2, 5.1 and 5
- Claude Fable 5.2, 5.1 and 5
- Claude Opus 5.6, 5.5, 5, 4.8 and 4.7
- Claude Sonnet 5.6 and 5.5

Claude Sonnet 5, Claude Haiku 5.5 and Claude Opus 4.6 are excluded for both executors. Choosing `claude-sonnet-5-5` works, while `claude-sonnet-5` brings back a `400 invalid_request_error`.